# Troubleshooting the computer use `zoom` action

This entry covers `zoom`, a member tool of the Claude API's `computer_toolset_20260801` toolset, used with a supported model such as Claude Opus 5.5. The call takes `region: [x0, y0, x1, y1]`, the top-left and bottom-right corners. Your application returns just that area at full resolution, scaled to fit inside your usual screenshot dimensions without changing its aspect ratio.

**Symptom: the model never zooms.** Claude Opus 5.5, like other models with this action, zooms when asked about small text or specific elements that are illegible at the screenshot's default resolution: sidebar file names, tab titles, status-bar text, line numbers, button labels. Replace a question about the whole screen with one about a particular region or element.

**Symptom: clicks miss after a zoom.** Check whether your code maps coordinates through the zoomed image. It shouldn't. Coordinates stay in the pixel space of the full-display screenshots that you return, with the origin at the top left, and are never relative to a zoom image. Downscaling is a second possible cause: if you shrink screenshots before sending them, enlarge the model's coordinates correspondingly before acting on the real display.

**Symptom: every zoom call fails.** All members are on by default, `zoom` included. An environment that can't produce zoom images should withhold the member through `configs`, the per-member settings on the toolset entry, instead of leaving it on and returning errors:

```json
{
  "type": "computer_toolset_20260801",
  "configs": { "zoom": { "enabled": false } }
}
```

Should a call still arrive for a withheld or unimplemented member, answer that block with a `tool_result` that has `is_error: true`.